**Letting a sandbox worker authenticate when Claude is reached through AWS**

Before it can pick up sessions, the environment worker for a Claude Managed Agents (beta) self-hosted sandbox has to authenticate. On Claude Platform on AWS it does so with AWS credentials, and a Claude Console environment key is not an option. You have a choice between two methods: authenticate through AWS IAM (SigV4), or give the worker an API key that was generated in the AWS Console.